# Questions and answers: expected limits of Claude for Android's app integrations

Claude for Android works with the phone's messaging, email, calendar, clock and map apps, and it reads health data from Health Connect, Android's central platform for health and fitness data. Health access is in beta for Pro, Max, and Ultra plans, in the US, on Android 14 or later. Several surprises come from known limits.

**A feature behaves one way on my phone and another way on a friend's. Why?**
The Android version and the device manufacturer can both matter. Some features may vary depending on either one.

**Why doesn't the email in my mail app match Claude's preview exactly?**
Android apps may apply slightly different formatting than Claude. The destination app always lets you edit the content before you send or save it.

**I set up Health Connect a few days ago. Why can't Claude show a monthly trend?**
A trend analysis needs historical data, and someone who only recently began using Health Connect may not have enough of it yet. A request like "Help me understand my workout patterns over the past month" depends on that history.

**Some health data appears, but one type is missing. What could explain it?**
Certain data types need a compatible wearable device, for example a Fitbit or a Samsung Galaxy Watch. It is also worth confirming that Claude has access to that data type under Settings > Apps > Health Connect > App permissions > Claude.